A bad process should be fixed before anyone automates it, according to one manufacturing chief's guidance for CEOs adopting AI. His other recommendations were to assign dedicated people, connect the company's data first, target the most important problems, celebrate wins loudly, and pass along what works from team to team. He urged full commitment, telling leaders to "burn the ships." This advice came from David Humphreys, who heads TAMKO Building Products, a roofing shingle maker that uses Claude.